**Q: I'm new to UX research. How do Zapier's designers use Claude when they talk to customers?**

They build prototypes during the interview itself. Anthropic's Claude Enterprise case study reports that Zapier's Design teams use Claude artifacts to prototype rapidly during customer interviews. Artifacts are the Claude feature that Reid Robinson, Zapier's Lead Product Manager of AI, praised for bringing ideas to life "so quickly and simply."

With artifacts, the designers show concepts in real time that would normally take weeks to develop. A potential user can react to a design on the spot, and the team can iterate on it while the conversation is still going.